Halfway through a chat, a pharmacology researcher asks Claude to pull records from an outside site through a Claude Science plugin. The request needs an access key, and he has one from that site but never gave it to Claude.

He doesn't have to go searching through settings. When Claude needs an API key for a site that a Claude Science plugin uses and he hasn't saved one, a card appears under Claude's reply and lets him add the key there. On Team and Enterprise plans, an Owner must first turn on the **API keys for plugins** toggle in **Organization settings > Capabilities** and allow the site if it's waiting. Claude uses a saved key for code that runs in the cloud, in his own chats that aren't shared.